**Troubleshooting MongoDB Atlas with Claude Managed Agents**

These entries apply to the Python recipe "Fraud Review Agent with MongoDB Atlas and Claude Managed Agents" in the Claude Cookbook (June 22, 2026).

**The MongoDB connection string appears in session history.**
This is the hazard of using Path B on a cloud sandbox. Path B puts pymongo inside the sandbox, supplies `MONGO_URI` as an ordinary container environment variable, and lets the agent query from its bash tool. It is meant only for sandboxes that you run on your own infrastructure. On a cloud sandbox, move the queries to a host-side custom tool (Path A).

**The setup check says the server predates `$rankFusion`.**
`build_rank_fusion_pipeline` depends on that stage, which needs MongoDB 8.0 or later. The stage takes a "vector" pipeline (`$vectorSearch`) and a "lexical" pipeline (`$search` plus `$limit`) under `input.pipelines`, and merges them by reciprocal rank in a single server-side aggregation. Point `MONGO_URI` at an Atlas cluster of any tier or at a self-hosted 8.0+ server.

**Hybrid search returns only `k` documents although each branch fetches more.**
That is the design. The builder requests `max(50, k * 10)` vector candidates and `max(k * 4, 20)` results per branch, then cuts the fused list to `k`.

**Hybrid results should lean toward exact keywords, or toward meaning.**
Both input pipelines have a uniform weight of 1. Add `"combination": {"weights": {"vector": w, "lexical": w}}` to the `$rankFusion` stage and give the preferred branch the larger value.

**No embedding provider key is available.**
Seeding and index creation do not need one. The fixture under `example_data/mongodb_on_cma/` ships with its embeddings already computed.